SCIM provisioning lets Microsoft Entra ID automatically provision assigned people into Claude. It has two conditions. On the Microsoft side, the organization needs a Microsoft Entra ID P1 or P2 license. On the Claude side, SCIM is available only on Enterprise plans and eligible Console organizations. Team plans skip the SCIM step when they set up Entra single sign-on (SSO), and they can use JIT (just-in-time) provisioning instead.